Leaving `cma-with-repositories` out of a worker's startup fails silently on a self-hosted Claude Managed Agents server. The script, copied from `image-build/with-repositories.sh` in the release archive, is what clones one session's repositories. A worker launched without it still runs the session, but no repository is present, and no error is returned to the client that started the session.